`subject_claim` and `groups_claim` tell a self-hosted Claude Managed Agents server which claims to read from a single sign-on token. Both are fields of an `auth.issuers` entry. `subject_claim` names the claim that identifies the caller and defaults to `sub`. `groups_claim` names the claim that lists the caller's groups and defaults to `groups`. In either field, a name that starts with `/` is a JSON Pointer into nested claims.

```yaml
subject_claim: sub
groups_claim: /app/groups
```